**`/status` for checking the sandbox in one Claude Desktop SSH session**

`/status` shows the sandbox state of a single SSH remote session in Claude Desktop 2.31226.0 or later. The user opens the session, waits until Claude has finished replying, and enters `/status` in the message box. If the policy includes the sandbox, the **Sandbox** row of the **Session info** card shows a value. If the row is missing, the user sends a message and enters `/status` again after Claude's reply.